Mark Swan, CEO and co-founder of Nevis Wealth, expects Claude's role in the company's wealth management platform to grow. "As we scale, we expect Claude to power an increasing share of our platform, from meeting intelligence to agentic processes," he said. He continued: "We see Claude powering some of our most advanced AI agents, enabling fully autonomous operational pipelines that support thousands of financial advisors across the US."